The head of a small consultancy notices that the AI tools their staff teach to clients change faster than the slide decks do, and wonders how a team of a few dozen people can stay current. Blank Metal, an AI-native engineering firm of 30 people, faced the same question. In a Claude customer Q&A, its Chief Revenue Officer Elli Rader said Claude updates were coming almost weekly and described three habits in response. The team constantly learns what is new. It rolls what it learns into its training and its builds. It also works hard at testing almost all of it on Shippy, the firm's internal platform, which is powered by Claude. By Rader's account, new Claude releases reach both the sessions Blank Metal teaches and the software it builds.